**Recognizing the worker's calls by their paths (Claude API, beta Environments)**

Three path suffixes identify the requests that the pre-built environment worker in the Claude SDKs and CLI makes on its own. A POST to `/v1/environments/{environment_id}/work/{work_id}/heartbeat` is the Record Heartbeat endpoint. A POST to `/v1/environments/{environment_id}/work/{work_id}/ack` is Acknowledge Work. The third takes no work item identifier and uses GET: `/v1/environments/{environment_id}/work/poll` is Poll for Work. All three are listed among the Work endpoints of the Claude API's beta Environments reference.